A `MessageAccumulator` in the Anthropic PHP SDK is obtained from a static factory method: `MessageAccumulator::forMessages()`, or `forBetaMessages()` for streams from `->beta->messages`. Inside the `foreach` loop, `accumulate($event)` hands it every event of the Claude API stream. After the loop, `isComplete()` reveals whether the stream ended early, and that check belongs before the call to `message()`, which returns the assembled message.

```php
use Anthropic\Lib\Streaming\MessageAccumulator;

$accumulator = MessageAccumulator::forMessages();
foreach ($stream as $event) {
    $accumulator->accumulate($event);
}
if (!$accumulator->isComplete()) {
    throw new RuntimeException('The stream ended early');
}
$message = $accumulator->message();
```